A rich text editor component that JetBrains had tried to build a few times over the years was "almost one-shotted" when one of its tech leads took it on with an AI model. CTO Vladislav Tankov told this story in an August 2026 Anthropic interview to show when JetBrains looks beyond Opus, which he said is seen as a dependable workhorse. For problems that call for good reasoning and something close to a partner, where the developer is unsure how to proceed, the choice he named was Claude Fable 5.